The sole lawyer at a small publishing house has an author agreement ready, but no electronic signing service is linked to his setup, and one party prefers to sign on paper. He asks whether the preparation can still be done.

The /signature-request skill in Anthropic's Legal Productivity Plugin has a branch for this case. When no e-signature tool (placeholder `~~e-signature`) is connected, the skill tells Claude to produce three things in place of sending an envelope. It is to generate a signing instruction document, provide the document formatted for wet signature or manual e-sign, and list all signers with their contact information. A wet signature is one made by hand in ink.

The lawyer then holds the instructions, the formatted agreement and the contact list needed to circulate it. The earlier steps, the pre-signature checklist and the signing configuration, come before this branch as usual.